**Got a minimal Python snippet to pull a token from the Idira SWA Agent and print its claims? Checking my Claude federation rule.**

With py-spiffe installed and `SPIFFE_ENDPOINT_SOCKET` pointing at the Secure Workload Access (SWA) Agent socket, fetch a JWT-SVID for the Anthropic audience and decode its middle part:

```python
import base64, json
from spiffe import JwtSource

with JwtSource() as source:
    svid = source.fetch_svid(audience={"https://api.anthropic.com"})
payload = svid.token.split(".")[1]
claims = json.loads(base64.urlsafe_b64decode(payload + "=" * (-len(payload) % 4)))
print("iss:", claims["iss"])
print("sub:", claims["sub"])
print("aud:", claims["aud"])
print("lifetime (seconds):", claims["exp"] - claims["iat"])
```

Location matters. SWA issues no JWT-SVID to a debug container or host shell that your node group's policy doesn't match, so run it in the application container or as the workload's user. Then compare `sub` with the SPIFFE ID in your Workload Identity Federation rule.